Two teams at a ferry operator share one Google Kubernetes Engine (GKE) administrator. One team is installing release 0.16.0 of self-hosted Claude Managed Agents for crew-roster agents. The other wants the latest release for a timetable assistant, on a cluster that is still below 1.36.3-gke.1767000. The administrator normally lets GKE update everything on its own.

Both clusters need automatic upgrades held, but the plans differ. The 0.16.0 install should remain on GKE 1.35. If that cluster moves ahead, there is no return, because GKE can't take a cluster back to an earlier minor version.

For the timetable team, the hold comes with a deadline. They hold upgrades, install, and then migrate their sandboxes, the pods where agent tools run, before the hold ends. Until 1.36.3-gke.1767000, the install uses the Agent Sandbox add-on's `v1alpha1` API, and an automatic upgrade can break those sandboxes.